Keyboard users editing a deck in Claude Slides can jump among the top toolbar, the current slide, the floating formatting toolbar, the thumbnail list, and the properties panel, landing at their last position in each. The forward jump is F6 and the backward jump is Shift+F6. An alternative is Cmd+F6 and Cmd+Shift+F6 on Mac, or Ctrl+F6 and Ctrl+Shift+F6 on Windows. If the key does nothing, check whether a menu, pop-up, or dialog is open or a presentation is running, because F6 is paused in those situations.